Claude in Excel carries context through a conversation. Issues that it flagged earlier remain available, so the user can circle back with a message such as "Let's go back to the issues you identified" after working on something else. There is no need to re-explain the problems or to re-read the workbook model.